**Q: I have a contract with IP terms and a codebase full of open source dependencies. Do I use the same `ip-legal` command for both?**

You use two different commands in the claude-for-legal IP Counsel Plugin:

```
/ip-legal:ip-clause-review [file]
/ip-legal:oss-review [repo / file list]
```

Give the agreement to `ip-clause-review`, which reviews its IP clauses: assignment, license grant, IP indemnity and OSS reps, meaning the representations about open source software. The codebase goes to `oss-review`, as either a repo or a file list. That command checks open source license compliance, looking at copyleft obligations, attribution and license compatibility.